# Questions and answers on dates and sequence in RFQ intake

These answers describe the customer-inquiry-intake skill in Anthropic's Claude for Manufacturing plugin, which extracts details from requests for quotation (RFQs).

**In what forms do RFQs arrive?**
The skill lists five: a forwarded email thread with the requirement buried in it, a phone photo of a marked-up print, a customer portal export with fields in an unfamiliar order, a spreadsheet of line items without drawings, and a PDF drawing package with a "can you do this?" email. An estimator might get all five in one week.

**Why does the timestamp on a portal export matter?**
Portal exports carry a generation timestamp, and Claude is told to note it while extracting the portal's fields into the intake form. An export pulled a week ago may no longer match what the portal says today. The response deadline is also usually counted from the portal's date, not from the day the file reached the plant.

**Is the newest message in a forwarded thread the requirement?**
It may not be. The skill's example has the requirement in the fourth message down. Claude is told to read the thread, cite the message that each field came from, and not treat the latest message as the requirement just because it is latest.

**How can a revision of an earlier RFQ be recognized?**
The skill names three signals worth checking. The customer's own reference may reappear. The same part and customer may turn up within a short window. A filename or subject line may contain "revised," "updated," or "rev 2".